**Adding a new organization-owned Plugin**

To bring a Plugin into existence under an organization's ownership on the Claude platform, upload the files that make up its first version. One request produces both the Plugin and that initial version. The path takes no `{plugin_id}`, and the method is POST:

```
POST /v1/organizations/plugins
```

In the beta organization Plugins API, this operation is called Create Plugin.